# What is already in place when a Claude Managed Agent takes its first step

A session in Claude Managed Agents runs an agent inside a container, and the `resources` list given at session creation decides what that container holds. For code hosted on GitHub, the entry has `type: "github_repository"`. The clone happens while the session initializes, so the agent finds a working copy waiting before it executes anything.

Three fields are mandatory: `type`, `url` (the GitHub repository URL) and `authorization_token` (a GitHub Personal Access Token with access to the repository). Two optional fields, `mount_path` and `checkout`, control where the code lands and which version arrives.

| Field | If omitted | If set |
|---|---|---|
| `mount_path` | Cloned to `/workspace/<repo-name>` | Cloned to the given path |
| `checkout` | The repository's default branch | `{type: "branch", name: "main"}` picks a branch; `{type: "commit", sha: "..."}` picks one commit |

An entry for `https://github.com/owner/repo` with only the three mandatory fields therefore puts the default branch at `/workspace/repo`.

Initialization has a second effect in cloud sandboxes. Any skills kept in the `.claude/skills` directory at the repository's root are loaded for the agent. The discovery runs a single time per session and reads the repository as it was checked out at the start, which means the `checkout` value also determines which skills the agent gets. This automatic loading is limited to cloud sandboxes.

Startup time improves with reuse. Managed Agents caches mounted repositories, and a later session that uses the same repository starts faster.